**Bundle names in Claude Tag are not unique**

A Claude Tag bundle's `display_name` can be shared by two bundles. This affects retries of `POST /v1/organizations/claude_tag/bundles`, the request that creates a bundle in the Claude Tag API (beta, Claude Enterprise plan). If that request times out or returns a `5xx` error, wait a minute and list your bundles to see whether the bundle is there. Send the request again only after that check.